**Q: We already manage everything through Azure. Does Anthropic's Foundry cost webinar deal with the controls we have, or only with new tooling?**

It was set to cover both. The agenda of "Claude in Microsoft Foundry: control the cost, prove the value," scheduled for November 12, 2026, included how far an organization's existing Azure controls go in three areas: access, usage limits, and visibility. A separate agenda item covered where the Claude apps Gateway fits alongside those controls. The Gateway adds per-user identity, dollar caps, and team attribution for developer tools such as Claude Code running on Foundry.